A veterinary clinic network's developer pushes forty plugins into a Claude Tag Bundle in one call, gets `503`, and wraps the call in a loop that resends it forever. The Claude Tag API (beta, Claude Enterprise organizations only) needs different handling when the `503` concerns a Bundle's repositories or plugins.

First, read the list again to learn what was stored. Retry only if the change is still needed, use exponential backoff, and cap the number of attempts, since some causes last.

Because this request added many plugins, the developer should also break it into several smaller requests. Every plugins request replaces the whole list, so each one must carry the current list plus a few more plugins. Sending only the new batch would replace the plugins that were already there.